**Questions and answers on the idea-generation skill**

*Where does the skill live, and what does it do?*
It belongs to the market-researcher agent plugin in Anthropic's GitHub repository anthropics/financial-services. It screens stocks and sources investment ideas systematically, surfacing new long and short candidates through a mix of pattern recognition, thematic research and quantitative screens.

*Does it look at corporate events as well as financial ratios?*
Yes. Its special situation screen has five categories: management changes at companies that are underperforming, activist involvement, companies emerging from restructuring, spin-offs in the last 12 months, and recent IPOs (initial public offerings) or SPACs (special purpose acquisition companies) with lockup expirations. A lockup is a period during which certain holders cannot sell their shares.

*What does it say about popular trades?*
It says to avoid crowded ones. The suggested checks are how many analysts cover the name, what the short interest is and what the ownership data shows.

*What does a contrarian idea need?*
According to the skill, an idea that runs against the consensus needs a catalyst. It treats being early with no catalyst as equivalent to being wrong.

*Does it single out short ideas for caution?*
Yes. The skill says that short ideas need higher conviction because their risk is asymmetric and their timing is harder.

*How can a user tell which methods work?*
The skill recommends tracking idea hit rates over time, so that it becomes clear which screens and approaches produce the best ideas.